A solo insurance broker is curious about pulling business contact details into his chats with Claude, but he is wary of paying for a data service before seeing whether it suits his market.

RocketReach's listing in the Claude marketplace addresses this with the line "Try for free at rocketreach.co." The free trial offer points to RocketReach's own site, so that is where he would go to try the service. RocketReach is the connector that finds verified work emails, phone numbers and company data inside a Claude conversation, and it is added through the "Add to Claude" button on its listing. If buyer intent signals matter to his evaluation, he should keep in mind that the depth of intent data depends on the plan.